**Q: What starts Claude Approvals, and who can stop it?**

Claude Approvals starts when a policy file is merged to the repository's default branch, and an Owner can turn it off. It is the Claude Ship agent that applies an approval policy your team writes as a file in the repository, so merging that file is the trigger. The other two parts of Claude Ship work differently: an admin turns on Code Review and PR Steward by repository in organization settings. Turning off usage credits doesn't stop an agent that's already on, so that is not a way to halt Claude Approvals.